Stale rows build up in an inventory that drops plugins only when a deletion event arrives. In Claude Enterprise, a plugin removed by a Git synchronization, by deletion of its marketplace (one `marketplace_deleted` event), or by deletion of a member's account or the organization has no event of its own on the Compliance API Activity Feed. The Plugins API reports no deletions either. The remedy is a periodic full pass over `GET /v1/organizations/plugins`, where removed plugins no longer appear.